**Hosted timings in the Zoom Scribe runbook**

The Scribe runbook in the partner-built Zoom plugin for Claude records hosted timings observed from its deployed sample. A ~17.2 MB MP4 completed in ~26s, a ~38.6 MB MP4 in ~26-37s, and a ~59.2 MB MP4 in ~32-34s on the backend. Some of the ~59.2 MB requests still surfaced as a frontend `504` even though the backend later completed with `200`. The runbook says to treat these figures as deployment observations, not hard API guarantees.